**One upload, many requests**

Tenants of a coworking space send a support bot dozens of questions a day, and the bot ships the whole member handbook along with each one.

The Claude Platform Files API splits this into two steps in Python. First, `client.files.upload(file=...)` stores the handbook and returns an object whose `id` identifies it. Second, `client.messages.create(...)` points to that ID as `file_id` in a content block whose source type is `"file"`.

```python
import anthropic
from pathlib import Path

client = anthropic.Anthropic()
uploaded = client.files.upload(file=Path("handbook.pdf"))

for question in ["How do I book a room?", "Are guests allowed?"]:
    response = client.messages.create(
        model="claude-opus-5-6",
        max_tokens=16000,
        messages=[{
            "role": "user",
            "content": [
                {"type": "text", "text": question},
                {"type": "document",
                 "source": {"type": "file", "file_id": uploaded.id}}
            ]
        }],
    )
```

The same ID serves any number of later calls with no new upload. This needs SDK 0.124.0 or later, and the file content used in messages is billed as input tokens.